Having given her brewery's planning agent a toolset, Ingrid searched for one more tool type that would let it hand supplier research to a second agent. Claude Managed Agents (beta) has no such `tools[]` entry. Delegation is configured through `multiagent`, a top-level field on `agents.create()` and `agents.update()`, with the type `multiagent_20261001`. The agent carrying the field becomes the coordinator, and the agents it lists are its roster. In the Python SDK:

```python
planner = client.beta.agents.create(
    name="Brew planner",
    model="claude-opus-5-6",
    system="You plan production. Delegate supplier research to the researcher.",
    multiagent={
        "type": "multiagent_20261001",
        "subagents": {"type": "enabled", "predefined_agents": [researcher.id]},
        "workflows": {"type": "disabled"},
    },
)
```

The roster is resolved from this config, so `sessions.create()` needs no roster argument. Ingrid disabled dynamic workflows, which are on by default, to keep costs down. The SDK sets the `managed-agents-2026-04-01` header automatically. On Amazon Bedrock, `multiagent` takes only the older `coordinator` type.